**Decision guide: what each data-handling setting changes for Security posture attestations**

Attestations on the Security posture page in claude.ai record an organization's standing on security controls. Anthropic stores each control's latest attestation as fields (including control, value, dates, and account) plus a comment, the written answer saved with it. Three data-handling settings bear on this storage, and none shortens how long the fields or a saved comment are held.

| Setting | What happens to fields | What happens to the comment |
| --- | --- | --- |
| Customer-managed encryption keys (CMEK) | Stored, without encryption by your key | Stored and encrypted with your key |
| Zero data retention (ZDR) for Claude Code | Stored | Stored |
| HIPAA-ready Enterprise plan | Stored | Usually cannot be saved, though any saved comment is stored |

**If the question is encryption,** CMEK is the relevant setting, and your key covers the comment only. Timing also matters. A key might not take effect the moment it is set up, and a comment saved before it takes effect remains under Anthropic's key.

**If the question is retention,** do not expect ZDR for Claude Code to remove anything from an attestation. Both parts are stored under it.

**If the question is whether people can write comments,** check for a setting that blocks them, such as those of a HIPAA-ready Enterprise plan. When an organization cannot save comments, the page shows no comment box and requests no answer. A blocking setting holds even in combination with CMEK or ZDR for Claude Code, so adding either one does not bring the comment box back.